# Reference card: what `query()`, `startup()`, and `prewarm()` return

In the TypeScript Agent SDK (`@anthropic-ai/claude-agent-sdk`), these three functions differ in return type and in how they fail.

| Function | Return type | What you get |
| :- | :- | :- |
| `query()` | `Query` | An object extending `AsyncGenerator<SDKMessage, void>` with additional methods |
| `startup()` | `Promise<WarmQuery>` | A handle to a Claude Code subprocess that is ready for a prompt |
| `prewarm()` (alpha, v0.3.282 or later) | `Promise<SpareProcess>` | A spare process that `claim()` binds to a session |

Only `query()` hands back something you iterate directly. The other two return promises and accept the same parameter shape:

```typescript
function startup(params?: {
  options?: Options;
  initializeTimeoutMs?: number;
}): Promise<WarmQuery>;

function prewarm(params?: {
  options?: Options;
  initializeTimeoutMs?: number;
}): Promise<SpareProcess>;
```

**`options`.** For `startup()`, this is the same as the `options` parameter of `query()`. `prewarm()` takes the same `Options` type.

**When they resolve.** The `startup()` promise resolves after the subprocess has spawned and finished its initialize handshake. The `prewarm()` promise resolves once the spare can be claimed.

**When they time out.** For both functions, `initializeTimeoutMs` is the longest wait for initialization in milliseconds, with `60000` as the default, and missing the deadline rejects the promise with a timeout error. For `startup()` on v0.3.304 or later, leaving the value unset excludes time spent in SessionStart and Setup command hooks, up to 10 minutes in total.

**Diagnosing a failed `startup()`.** Look on the rejected error for `startupFailureReason`, which holds a `startup_failure_reason` value. The property is untyped and requires Agent SDK v0.3.312 or later.